**What `isLocalDevMcpEnabled` set to `false` leaves alone**

`isLocalDevMcpEnabled`, set to `false` in Claude Desktop on 3P with `allowedPluginMcpServers` unset, limits the local (stdio) MCP servers that a Code session accepts. The limit doesn't cover the organization's managed servers, which are listed in `managedMcpServers`, and it doesn't cover the servers from the organization plugins directory. One part of that directory is still affected: its `.mcpb` and `.dxt` files are subject to the limit.